**Q: I'm new to IP work and my team uses Anthropic's ip-legal plugin. What will I see in the memo it produces for an incoming cease-and-desist?**

The cease-desist skill in the claude-for-legal ip-legal plugin uses a template titled "C&D Received — Triage". Its headings cover the assertion, rights validity, legal basis cited, plausibility assessment, our exposure, options, deadlines and immediate actions. The options run from A to F: comply quickly, negotiate, respond firmly, ignore and preserve, pre-empt with a DJ (declaratory judgment) action, and file to cancel or invalidate. Each option gets a rationale, tradeoffs and a next step. The recommendation names one option, gives two sentences on why, and carries the tag `[SME VERIFY: counsel to confirm before executing]`, where SME means subject-matter expert.